**`CLAUDE_CODE_MAX_WEB_SEARCHES_PER_SESSION`**

`CLAUDE_CODE_MAX_WEB_SEARCHES_PER_SESSION` is the environment variable that raises the cap on WebSearch calls in Claude Code. An interactive terminal session is otherwise limited to 200 calls. Set the variable to a positive whole number, such as `500`:

```bash
export CLAUDE_CODE_MAX_WEB_SEARCHES_PER_SESSION=500
```

The cap can be raised this way, but it can't be turned off.